Tomás, a freelance translator, is writing a script that sends draft subtitles to Claude for a first pass. He's choosing between two individual subscriptions and wants to know how much of his script's monthly usage each one would pay for.

The number he needs is the monthly API credit for the Claude Platform, which covers use of the Claude API from his own code. The Max plan includes $100 a month, and the Ultra plan includes $200 a month, so Ultra gives him twice the amount.

He should compare those figures with what he'd spend within a single billing cycle, because unused credits expire at the end of each cycle and don't roll over. Free and Pro plans include no such credit. With either Max or Ultra, he can claim once he has been on the plan for seven days.